**My usual follow-up is a quick "just bumping this." Will outreach-composer write those for me when someone doesn't reply?**

It is told not to write a follow-up with only that content. The outreach-composer skill in Anthropic's Small Business plugin requires each message in a sequence to add something new. Its reason is that a follow-up whose entire content is "just bumping this" trains people to ignore the sender. Every touch, meaning every message to the prospect, needs a fresh reason to exist. The skill names four kinds: a different angle, a relevant result, a genuinely useful piece of information, or a clean close-out.